**Carrying database names from the old stack to the new one**

A translation agency's upgrade halts with `required variable CMA_PG_USER is missing a value`. Its developer needs the new release to find the existing data.

On Docker Compose, self-hosted Claude Managed Agents provides `keep-names.sh`, which records database and volume names in `.env`. Using a terminal set up as for preparing the new release, he starts in the old Compose directory and brings it up, because the script reads the old containers. `<new-directory>` is the new Compose directory's full path:

```bash
docker compose up -d
sh "<new-directory>/keep-names.sh" && cp .env "<new-directory>/"
```

If the script failed or didn't run the first time, he also runs `cp compose.config.yaml "<new-directory>/"`. Next he redoes his edits for the new release in each overwritten file. From the old directory, he continues with the "Start the new release" step, which stops the old stack first.